**How to Start a Job with Claude for Small Business**

Claude for Small Business is Anthropic's bundle of connectors and ready-to-run workflows for small business software. Getting it working takes three steps, followed by a review.

1. **Switch it on in Claude Cowork.** The package is enabled with a toggle inside Claude Cowork.
2. **Connect your tools.** Link the software your business uses. The supported tools are Microsoft 365, Google Workspace, Docusign, Canva, HubSpot, PayPal, and Intuit QuickBooks.
3. **Pick the job.** Choose the task you want done. Anthropic gives three examples: planning payroll, closing the month, and chasing invoices. These are offered as examples of jobs, introduced with "such as," not as the full set.
4. **Approve before action.** Nothing sends, posts, or pays until you have approved it. Anthropic states the rule this way: "You approve before anything sends, posts, or pays."

Suppose an owner keeps the books in Intuit QuickBooks and has overdue invoices. The owner would toggle on Claude for Small Business in Claude Cowork, connect QuickBooks, and choose chasing invoices as the job. If the workflow leads to something that would be sent out, it waits for the owner's approval first. The same checkpoint applies to closing the month or planning payroll: an entry that would post or a payment that would go out needs the user's sign-off beforehand.